**Usage and Cost Analytics API (beta): capabilities new to Claude Enterprise**

The Usage and Cost Analytics API goes past the legacy Claude Enterprise reports in several ways besides returning every group in every time bucket:

- `actor` or `actor_type` can be grouped together with other dimensions, on usage and on cost.
- Rows can be ranked by a chosen metric over the whole range, or ordered by time bucket.
- The same integration also serves Claude Console organizations.
- Usage and cost can be broken down by claude.ai project and project tag, if the organization has access to project tags.